One try per model, and one to three models: those limits apply when you name retry models for refused Claude API requests. After a model's single attempt, the following one in the list takes its turn. What you can set for a model is equally narrow. Besides its ID in `model`, you may give `speed`, `thinking`, `max_tokens` and `output_config`. An extra key such as `tools` produces a 400 error, as does an empty list or one with four models. These rules govern the entries of the `fallbacks` list in the server-side fallback beta.